Three services at a car-wash franchise ask Claude to check bay availability on a private Model Context Protocol (MCP) server, and each was written by a different contractor. Comparing them, the lead developer finds three different beta strings and wonders which two services lack the required one.

All three are fine on that point. The services reach the server through an MCP tunnel on Claude Platform, a research-preview feature, and a Messages API request that uses a tunneled server must include a beta header. Any one of these values satisfies the requirement:

- `mcp-client-2026-11-21`
- `mcp-client-2026-09-15`
- `mcp-client-2025-11-20`

Over HTTP the value goes in the `anthropic-beta` header. In the Python SDK it goes in the `betas` list of `client.beta.messages.create`, for example `betas=["mcp-client-2025-11-20"]`. A fourth string, `mcp-tunnels-2026-06-22`, is the separate beta for the Tunnels API and is not among the three accepted for Messages API requests.